**Need the path prefix to watch for new EFS objects. Top level of the bucket?**

It's inside your organization's folder of the bucket, under this prefix:

```
safeguards-data/slab/
```

For a workspace on Claude Models on Google Cloud (Anthropic managed) that uses Enterprise Frontier Safeguards (EFS, in beta) with your own bucket, that is the location to watch for new objects once you send test requests. Those objects are Sealed Safety Data, and they don't tell you that Transcripts or Safety Cases arrive. Note when the first new one appears, because you send only test requests until 10 minutes after it. If another workspace already sends data to the same bucket, new objects there don't show that your change took effect.